**Retriever returns product photos too. Pack them into the result?**

*Experienced with multimodal messages on the Claude API, so I assumed a `search_result` block's `content` array takes whatever a user message takes. My catalog hits each include a description and a photo.*

That assumption doesn't hold. Inside a search result, `content` supports text blocks only; images and other media aren't supported. Put the description in the result and handle the photo separately.

In a Messages API user message, an image block can sit next to the `search_result` block as a sibling. That option disappears inside a tool result: once a `tool_result` contains a `search_result`, all of its blocks must be `search_result`, and adding an image there returns a validation error.